**Q: I assumed a Claude Code hook has to return `"continue": true` explicitly, or else processing halts. Is that how it works?**

No, `continue` defaults to true. Processing halts when the hook sets it to false. Anthropic's hook-development skill, part of the plugin-dev toolkit, gives a standard JSON output for all hooks with three fields:

```json
{
  "continue": true,
  "suppressOutput": false,
  "systemMessage": "Message for Claude"
}
```

The first field, `continue`, halts processing if false and has a default of true. The second, `suppressOutput`, hides the hook's output from the transcript and has a default of false. The third, `systemMessage`, holds a message that is shown to Claude.